Suppose an application built on Claude Managed Agents needs a credential store labeled for one of its users and tagged with that user's external ID. In Go, the label goes in `DisplayName`, written as an ordinary string with no `anthropic.String` wrapper, and the ID goes in `Metadata`, a map from strings to strings. Both fields belong to `anthropic.BetaVaultNewParams`, and the call that creates this store, called a vault, is `client.Beta.Vaults.New` in the SDK's `Beta` namespace.

```go
params := anthropic.BetaVaultNewParams{
    DisplayName: "Bob",
    Metadata:    map[string]string{"external_user_id": "usr_def456"},
}
vault, err := client.Beta.Vaults.New(ctx, params)
```